**I have broader permissions than most people in our Slack channel. Doesn't that mean Claude can reach more when I'm the one who tags it?**

It doesn't. Claude Tag uses what is called agent identity: in channels, Claude acts under its own service accounts, which an admin provisions, and not as the person who asked. Claude Tag connectors authenticate the agent itself, not any person. What Claude can reach is set per channel, so everyone in a channel works with the same access, whatever their individual permissions are.

There is one way to bring your own access in. Claude can use your personal connectors in a channel for your own tasks, but only after you allow it.